**Decision guide: should you set `OTEL_LOG_MANAGED_SETTINGS=1` for Claude Code?**

Claude Code v2.1.274 or later sends the OpenTelemetry event `claude_code.managed_settings_resolved`, which describes the managed settings a session resolved. The variable `OTEL_LOG_MANAGED_SETTINGS=1` adds the redacted settings and a digest to it.

**Leave it off if you only need sources, helper status, or notice of changes.** The policy helper, whose output can serve as the managed settings, is reported either way. `managed_settings.helper.path` gives the configured `path` whenever a helper was selected, `managed_settings.helper.entry` is `"policyHelper"` in that case and absent otherwise, and `managed_settings.helper.applied` is `"output"` or `"none"` depending on whether the helper's output is in use. A changed setting value also produces a `change` event with the variable off. Such events go out only when an attribute differs from the last event sent.

**Turn it on to compare machines.** `managed_settings.resolved_sha256` is the SHA-256 of the resolved settings before redaction, serialized as JSON with keys sorted recursively and no whitespace. Matching digests mean matching managed settings. The digest is opt-in because hashing guesses can recover a short policy. It is absent on `refused` events and when no managed settings resolved.

**Turn it on to see some values, but not all.** In `managed_settings.settings`, Booleans, numbers, and fixed-option strings such as `permissions.defaultMode` are readable. `sandbox.network.httpProxyPort` and `sandbox.network.socksProxyPort` are exported as `"[REDACTED]"`, and so is every other string, including `model`, `apiKeyHelper`, `env` values, URLs, and commands. The event can't tell you which `model` a policy sets.

**Where to set it.** Use the `env` block of managed settings, user settings, or `--settings`, or the launch environment. Project and local settings don't turn it on, because a cloned repository can write them.